Claude Code 2.1.333 improved how Anthropic's coding tool recovers from an API refusal over image size. The improvement applies when the API refuses images for their size and lists which ones. In that case Claude Code removes only the listed images, and those images stay removed on later turns of the conversation.